Two conditions decide whether an MCP tunnel (Claude Platform, research preview) can be picked in the Claude Console's Create session dialog box: it must be in the workspace currently selected, and it must hold an active CA certificate. A missing tunnel is worth checking against both. To see the eligible ones for a Claude Managed Agents session, click **MCP server** under **MCP servers** and look at the top of the new card's **Select a server** dropdown menu.